Three reports land on a QA tester's desk in one week for an online fitness studio's class page. One quotes a console error, one quotes a message shown to a member, and one says that the video runs badly on some computers. She wants to know whether to file them together.

The Zoom Meeting SDK Web reference in the partner-built Zoom plugin for Claude (anthropics/knowledge-work-plugins on GitHub) lists three symptoms of missing cross-origin isolation:

- the error "SharedArrayBuffer is not defined"
- the message "Your browser doesn't support gallery view"
- performance degradation on certain machines or browsers

If her reports match these, they point toward one suspect. Cross-origin isolation is the state that a browser reports through `crossOriginIsolated`. To test the link, she can open the DevTools console on an affected machine and read `window.crossOriginIsolated`, which should be `true` for features that depend on SharedArrayBuffer.